A meeting-room booking helper runs under an organization that is HIPAA-enabled on Claude Platform. Its developer copied settings from a tutorial to show live status lines while Claude thinks and got a 400 error. She changed the display setting back but left the tutorial's beta header in a shared wrapper, and the errors continued.

The tutorial used thinking titles, a Messages API beta that streams short lines about what Claude is working on. Titles aren't eligible for HIPAA readiness. For a HIPAA-enabled organization, the header itself triggers the rejection: any request that sends `thinking-display-titles-2026-12-01` returns a 400 error.

The repair has two parts. Remove `thinking-display-titles-2026-12-01` from the wrapper so that no request carries it, and set `thinking.display` to a value other than `"titles"`. Thinking titles stay unavailable to this organization.